The school board has approved giving staff Claude, and Angela, the district's chief technology officer, has been told to get it started. She needs to know where to go, what she will be agreeing to, and how she'll hear back.

As an authorized administrator of a US K-12 district, she applies for a Claude for Teachers organization at claude.ai/k12districts, using her district email address. There she confirms that she is authorized and accepts three documents: the US K-12 Terms of Service, the US K-12 Public Sector Addendum, and the US K-12 Data Processing Agreement. Next, Anthropic's partner Goodstack confirms her affiliation with the district. Once she is approved, she receives an email with a link to the new organization. Only one application can be open per email domain at a time, so Angela should tell colleagues that she is the one applying.